**The `document` block inside `web_fetch_result`**

In a Claude Messages API response, a successful web fetch (`web_fetch_result`) delivers its material in a block with `type: "document"`. The block has a `title` (a string or null), a `citations` configuration (an object or null, whose boolean `enabled` defaults to false), and a `source`. Two source shapes exist. A base64 PDF source uses `type: "base64"` with `media_type: "application/pdf"`, and a plain text source uses `type: "text"` with `media_type: "text/plain"`. Each keeps its payload in a `data` string.

```json
{
  "type": "document",
  "title": null,
  "citations": {"enabled": false},
  "source": {"type": "text", "media_type": "text/plain", "data": "..."}
}
```